Rafael maintains a small open-source library whose repository has a default branch, several feature branches and a branch called gh-pages. He wants Claude Code to push finished work while he is away and wonders which pushes will go through.

In Claude Code's Auto permission mode, a separate classifier model reviews most actions before they run. It allows pushing to any branch of the repository being worked in, and that includes the default branch. There is one exception: any other branch whose name marks it as a deploy target, such as production or gh-pages. The classifier judges a push there on its own terms, so Rafael shouldn't count on a gh-pages push passing automatically. Force pushing is among the moves the classifier is designed to block. These guardrails are still evolving, and the docs carry the current lists.